**Our multi-tenant Claude Agent SDK service mirrors transcripts to shared storage so users can resume sessions. Can every customer's transcripts go to the same location?**

Give each tenant its own location. The mirroring is done by a `SessionStore`, the adapter that copies session transcripts from the container's local disk to durable storage. Whenever you pass one in a multi-tenant Claude Agent SDK deployment, in TypeScript or Python, separate the tenants inside it, for example with a distinct key prefix per tenant in your adapter. This step comes in addition to the per-tenant working directory and config directory, which separate files on the container's filesystem.